Mei has finished configuring Claude to fix pull requests in her team's analytics repository. Before announcing it, she wants proof that it responds, without waiting for a real failing build.

PR Steward can be tested with one pull request. Mei opens it from an account that has write access and that **Runs for** covers. **Runs for** is the Claude Ship setting that decides whose pull requests PR Steward works on. She then posts this comment:

```text
@claude steward
```

The `claude-pr-steward-watching` label should appear on the pull request. A comment headed **Claude PR Steward** appears too, unless PR Steward was muted. A missing comment can therefore simply mean that it's muted. A missing label is the sign to start troubleshooting PR Steward.